What might a single terminal-agent task cost on Claude Managed Agents at `high` effort? Anthropic's runs of August 27 to 28, 2026 put it between $8 and $15 USD, using list prices and the 5-minute prompt cache. That range held for Claude Opus 5, Claude Opus 4.8 and Claude Opus 4.7, the last of which hit its output cap and stopped in 11 of 148 attempts. The benchmark behind these figures was Terminal-Bench 3.